Molecular dynamics has a limited role in the binder-gauntlet skill from the anthropics/life-sciences repository. The authors of its thresholds reference state that they know of no published evidence that molecular dynamics improves binder hit rate beyond the standard confidence and interface filters. For that reason the reference directs that it be used "as a red-flag screen only".